**The `anthropic-user-profile-id` header on Amazon Bedrock**

`anthropic-user-profile-id` is the header in which the SDK client for the Claude API sends a user profile ID. Amazon Bedrock doesn't read it. A Bedrock request that carries the ID only in this header isn't attributed to an end customer, and you shouldn't rely on an error to catch the mistake. Send the ID in a top-level `user_profile_id` field in the request body, and don't use the Claude API SDK client for Bedrock.